**Disconnecting a customer from cancellation code**

Whenever a property manager cancels, a developer at a tenant-messaging startup opens the Claude Console and disconnects the account by hand. He wants the cancellation job to do it.

Claude Platform OAuth Linked billing (beta) accepts a revocation request from the back end: a JSON POST to `https://auth.claude.com/v1/oauth/revoke` carrying the app's client authentication. In this Python example, that is a client assertion, a JWT for the app's **Expected audience**. The `connection_id` is the ID stored when the customer linked, and `httpx2` is installed with the Anthropic Python SDK.

```python
import os
from pathlib import Path

import httpx2

assertion_jwt = Path(os.environ["CLIENT_ASSERTION_FILE"]).read_text().strip()

response = httpx2.post(
    "https://auth.claude.com/v1/oauth/revoke",
    json={
        "connection_id": "ocon_01HV9Z",
        "client_id": "clid_01ABcDeFgHiJkLmNoPqRsTuV",
        "client_assertion_type": "urn:ietf:params:oauth:client-assertion-type:jwt-bearer",
        "client_assertion": assertion_jwt,
    },
    timeout=10,
)
if not response.is_success:
    raise RuntimeError(f"Revoke failed: {response.status_code} {response.text}")

print(response.json()["revoked_connection_ids"])
```

The last line prints the connections that the request ended.